# Why Rule-Based Code Migration Hits a Ceiling: The Spotify Case

A deterministic migration script rewrites source code by fixed rules. It commonly relies on static analysis, such as transforming the abstract syntax tree (AST), the structured representation of a program's syntax. Spotify's fleet management infrastructure, built to apply changes across thousands of repositories, worked this way at first. Niklas Gustavsson, Spotify's Chief Architect and VP of Engineering, said in an Office Hours conversation with Boris Cherny that Spotify merged millions of pull requests from such scripts, covering code and configuration changes.

The method ran out of room early. Gustavsson's explanation was that "code has an enormous API surface," so changes get complicated very quickly. Consider the modest task of switching out one method in an API. The method might be called in five different ways, a lambda being one of them, and the script must recognize each form. Cherny, the creator of Claude Code, added a further case: once a program aliases the API to a variable, the script needs variable and state tracking to follow it. At Spotify, every migration script swelled to thousands of lines devoted to edge cases.

That burden led Spotify to try large language models almost as soon as the early ones appeared. Gustavsson placed this work before Claude, in the "early GPT days." The first results were poor, and he gave two reasons. The models of that period were not good enough, and Spotify's method was, in his words, "very naive." The team simply put the code in front of the model and asked it to one-shot the change, meaning to produce the whole edit in a single attempt. Progress came later, as the models improved and Spotify's thinking about the problem improved with them.